A freight brokerage's engineer keeps rewriting the instructions that help Claude prepare shipping quotes, and he cannot tell whether any rewrite helped. He is packaging them as an Agent Skill, a `SKILL.md` instruction file that Claude loads when relevant. Evaluation-driven development gives him a measurable process in five steps:

1. **Identify gaps.** Run Claude on representative quote requests without a Skill and document specific failures or missing context.
2. **Create evaluations.** Build three scenarios that test those gaps.
3. **Establish a baseline.** Measure Claude's performance with no Skill.
4. **Write minimal instructions.** Add only enough content to address the gaps and pass the evaluations.
5. **Iterate.** Run the evaluations, compare the results against the baseline and refine.

With a no-Skill baseline recorded, each rewrite has a fixed reference for comparison.